**Where does the advisor's answer show up in a Claude Managed Agents session, and do I have to create or clean up anything for it?**

The platform handles the thread for you. Each time the primary thread (the session's main conversation) consults its advisor model, the consultation runs as a platform-spawned thread named `anthropic.advisor`, which terminates itself when done.

The advice is delivered to the primary thread as an `agent.thread_message_received` event. To recognize advisor traffic in the Managed Agents beta, match the reserved name in the right field:

- Lifecycle events such as `session.thread_created` and `session.thread_status_terminated` carry it in `agent_name`.
- The delivery event carries it in `from_agent_name`.

With a redacted advisor such as Claude Opus 5.6, the delivered content your client sees is `[{"type": "redacted"}]`.